**Advisor threads and the child-thread concurrency bound**

An advisor thread is the short-lived platform thread on which a consultation with a stronger model runs in Claude Managed Agents (beta, `managed-agents-2026-04-01`). Sessions have a concurrency bound on child threads, such as those of the specialists a coordinator spawns, but advisor threads are exempt from it. A coordinator that has already reached its child limit can therefore still call its advisor tool and receive guidance.